**Code review: a Compliance API retry policy in Python**

A pull request added this function to decide what a client does after a Claude Compliance API failure. It takes the status code, the response headers and the parsed JSON body.

```python
def decide(status, headers, body):
    if "scopes" in body["error"]["message"]:
        return "new_key"
    if status == 429:
        return "skip_page"
    if status >= 500:
        return "retry"
    return "fail"
```

The review raised three problems. First, the permission check searches the message. Messages might be reworded, whereas the status code and `error.type` are contractual, so the branch should test those. A 403 calls for a key with the missing scope or the right key type, and on a project or file delete it can also mean that organization settings refused the delete.

Second, skipping ahead on a 429 is wrong. The client must wait the seconds in `retry-after` and repeat the call with its pagination cursor unchanged.

Third, server errors are retried blindly. A 500 requires checking `x-should-retry` first. The transient statuses 502, 503, 504 and 529 take exponential backoff unless that header is `false`.

The revision:

```python
def decide(status, headers, body):
    if status == 403 and body["error"]["type"] == "permission_error":
        return "review_key_or_delete_settings"
    if status == 429:
        return "wait_retry_after_keep_cursor"
    if status == 500:
        return "check_x_should_retry"
    if status in (502, 503, 504, 529):
        if headers.get("x-should-retry") == "false":
            return "fail"
        return "retry_with_backoff"
    return "handle_by_status"
```

The reviewer left one follow-up: the backoff branch still needs the exceptions for temporarily unavailable local sessions, deletes that were not run, and security posture errors.